# Worked Example: A Data Analysis Subagent for Claude Code

A team keeps asking Claude Code for SQL and BigQuery analysis with the same instructions. That repetition is the case for a custom subagent, an assistant with its own system prompt and tool access. Here is Anthropic's example `data-scientist`, with its body shortened:

```markdown
---
name: data-scientist
description: Data analysis expert for SQL queries, BigQuery operations, and data insights. Use proactively for data analysis tasks and queries.
tools: Bash, Read, Write
model: sonnet
---

You are a data scientist specializing in SQL and BigQuery analysis.

When invoked:
1. Understand the data analysis requirement
2. Write efficient SQL queries
3. Use BigQuery command line tools (bq) when appropriate
4. Analyze and summarize results
5. Present findings clearly
```

**Step 1: lay out the file.** Two `---` lines enclose YAML frontmatter. Everything below the second line is Markdown instructions for the subagent.

**Step 2: give it one job.** A subagent should excel at a single task. This one is confined to data analysis.

**Step 3: say when to delegate.** The description ends with "Use proactively for data analysis tasks and queries." A debugging subagent carries a similar cue: "Use proactively when encountering any issues."

**Step 4: list tools.** The `tools` value is comma-separated, here Bash, Read and Write. Granting only necessary permissions serves both security and focus.

**Step 5: choose a model.** The `model: sonnet` line is set explicitly for more capable analysis. Some definitions have no `model` line at all.

**Step 6: share it.** Check the project subagent into version control so teammates get the same definition.